**Keeping credentials safe when an agent's environment fails**

An operator running Claude Code or an Agent SDK application may want credentials to survive a problem inside the agent's environment. The way to get that is to store those sensitive resources somewhere the agent's environment doesn't include, so a failure there doesn't reach them. The design rests on dividing the system into parts that are trusted to different degrees, and the division between those parts is called a security boundary. High-security deployments are the ones where moving resources outside the agent's boundary is an option worth using.